**Untagged usage in Claude Enterprise reports**

Spend that shows up without a cost code may come from a period when the claude.ai project held no value for that category, called the tag key. Setting the value afterward doesn't relabel the earlier usage, whether the project was never tagged or its tag was removed and restored. Project tags apply only from the moment they are set, so a system using the beta Admin API should set them ahead of any work in the project.